**Q: I'm used to APIs where I send `page=2`, `page=3` and so on. Does that work for listing spend limit increase requests in the Claude API?**

The `page` parameter here is not a page number. The beta endpoint `GET /v1/organizations/spend_limit_increase_requests` uses cursor pagination. Each response includes `next_page`, which is a string or null, and the optional `page` query parameter takes that string from a previous response. The cursor is opaque, so send it back exactly as you received it and don't try to parse or construct one. In this call, `$NEXT_PAGE` holds the value from the previous response:

```bash
curl -G https://api.anthropic.com/v1/organizations/spend_limit_increase_requests \
    --data-urlencode "page=$NEXT_PAGE" \
    -H 'anthropic-version: 2026-10-21' \
    -H "Authorization: Bearer $ANTHROPIC_API_KEY"
```